Token counting, the `client.messages.count_tokens()` call in the Claude API, closes two gaps that an app has without it. An app that skips counting learns that an input is too long only when the request fails. It also sends every input that fits the model, however much that request costs. For a PDF-summarizing app, counting first means the request goes out only when the total is under a limit you set, and otherwise the user is asked for a shorter file.